Suppose an administrator copies a secret from one Google OAuth client and the **Client ID** from another into the entry for a Google MCP server such as BigQuery. Sign-in from Claude Desktop on third-party inference then fails because the pair doesn't match. The same failure occurs when the secret was deleted in Google Cloud. In both situations, the message in `main.log`, in the device's logs directory, is `invalid_client`.